"Do something with the sales numbers," wrote Kofi, a regional manager on a Max plan, and the answer he got wasn't what he had pictured. His account has the new Claude experience, which merges Claude Cowork and chat, so there is no mode to choose. What he can improve is the request itself.

Claude gives better results when Kofi briefs it as he would a colleague and covers three things. The first is the desired outcome, such as "a one-page summary" or "a spreadsheet with a tab for each region." The second is the format, such as a Word document, a slide deck, or a message to paste into Slack. The third is the inputs: the files, links, or apps Claude should work from. If he is unsure where to begin, he can ask Claude what it can help with.